An engineer at a property management firm loses a laptop. Its notes file held both a setup token and a connect token for the MCP tunnel that links Claude Enterprise to the maintenance ticket system. The team plans to revoke both tokens and call it finished.

The leaked-token procedure for MCP tunnels in Claude Enterprise has a narrower scope. It covers one kind of exposed token, either setup or connect. Its steps are to revoke the token, check the certificates and tokens, and deploy new connect tokens, and that last step applies only to a connect token leak.

When both kinds of token could be exposed, or anything else such as stored keys, a host, or an Owner's account, check when to respond to a compromise. The lost laptop held both kinds, so the team makes that check once it has ruled out a research preview tunnel.